The recommended effort levels for Claude Fable 5.2 follow a ladder, where effort is the parameter that controls thinking depth. Begin at `high`, the API default, because most of the model's gain in capability is already there. Move up to `xhigh` for the hardest long-running coding and agentic work, in cases where you have measured a gain. Hold `max` back for two purposes: measuring the model's ceiling, and the rare task for which time and tokens don't matter.